**Why a long table ends early in the Claude Code terminal**

Suppose Claude produces a 500-row Markdown table and you can see only part of it on screen. No data has been lost. Claude Code renders just the first 200 rows of any table longer than 200 rows and marks the remainder with `… N more rows not shown`, while the whole table remains in the conversation. To get every row, run `/copy`. When the table is too large for terminal reading, have Claude save it to a file instead.